**Update Workspace: what a successful call returns**

Update Workspace is a beta endpoint of the Claude API, called as `POST /v1/organizations/workspaces/{workspace_id}`. When the change succeeds, it answers with a `BetaWorkspace` object. An example 200 response identifies the Workspace with `id`, which starts with `wrkspc_`, and with `type`, which is `"workspace"`. Two timestamps appear, `created_at` and `archived_at`. The same example also carries `name`, `compartment_id`, `data_residency`, `display_color`, `external_key_id`, `tags`, `user_profile_id` and `inference_data_privacy`.